**Too narrow, counted twice, or untrue**

Grading criteria for a Claude-powered app can fail in three ways. A criterion may name one site, such as Wikipedia, when the real concern is credible sources. Two criteria may measure a single quality, which then counts double. A criterion may assert a hallucinated fact, for instance that an API returns a certain field. The fixes are to state the principle, check for overlap, and verify the claim in docs or code. Together they keep an eval rubric sound.